**No attestation shown does not mean none was made**

Someone may have attested to a security control even though `GET /v1/compliance/organizations/{organization_id}/security_posture` in the Claude Compliance API shows nothing for it. The endpoint does not return every kind of attestation, and a stored one of an unreturned kind appears as null. Null has other causes too: the control's status is `descriptive`, `not_applicable` or `not_evaluated`, the organization does not have that kind of attestation enabled, or in fact no one has attested. All of these cases look alike in the control's `attestation` field.